**What the second call's response must not contain**

The response to the second call of a file upload from Claude has two restrictions under the experimental File Uploads and Downloads extension (`io.modelcontextprotocol/files`). A remote MCP server must not answer that call with another upload request, the `input_required` result that asks Claude to send a file. It must also keep the upload URL and `requestState` out of its results and errors, treating both as secrets.